**`setupReconnectionHandlers()` in the Zoom plugin's RTMS bot example**

`setupReconnectionHandlers()` is a method of `ResilientRTMSConnection`, the class that reconnects the Real-Time Media Streams (RTMS) bot in the Zoom plugin from Anthropic's knowledge-work-plugins repository. It attaches the same disconnection handler, `handleDisconnection`, to the `close` event of the signaling WebSocket and of the media WebSocket. Losing either socket therefore triggers a reconnect through the class's `connect()` method. The `error` events on the two sockets are only logged.

```javascript
this.signalingWs.on('close', handleDisconnection('SIGNALING'));
this.mediaWs.on('close', handleDisconnection('MEDIA'));

this.signalingWs.on('error', (error) => {
    console.error('[SIGNALING] Error:', error.message);
});
```